**How much should an eval log?**

*Asked:* I store the final answer and the score for each case in my Claude agent eval. One score looks bizarre and I can't tell why without paying for another run. What should I have kept?

*Answered:* The full trajectory for each (case, rep) pair, where a rep is one repeated trial of a case. That covers every message, every tool call and its result, and every error. Save the grader's own inputs and outputs alongside them.

With those on disk, a surprising score can be traced to its cause without re-running anything: either it reflects a fact about the model or it exposes a bug in the eval. No other single habit does more to make an eval debuggable.